**Q: What tools and parameters does the clinical-trial-protocol skill use to find similar trials?**

Anthropic's skill, in the anthropics/healthcare repository, uses two tools from the ClinicalTrials.gov MCP Server. `search_clinical_trials` accepts `condition`, `intervention`, `sponsor`, `location`, `status`, `phase` and `max_results`. The `status` value is one of "recruiting", "active", "completed" or "all", and `phase` is one of "1", "2", "3" or "4". By default `max_results` is 25, and it cannot exceed 100. The second tool, `get_trial_details`, takes an `nct_id` such as "NCT04267848" and returns that trial's eligibility, outcomes, design and contacts.